**Schema checks that move into the application**

In some organizations, the API can't guarantee that Claude Fable 5.2's tool input fits a schema, so the application validates each input itself before acting on it. Such an application keeps `tool_choice` at `{type: "auto"}`, writes an explicit instruction asking for the tool, and leaves `strict` off. The condition behind this pattern is customer-managed encryption keys: with them in place, Claude Fable 5.2 supports neither strict tool use nor JSON outputs.